**Preparing repositories that threads pull in on demand**

Leaving a repository off a Claude Code project doesn't remove its setup requirements. Before a cloud thread (a cloud session running one of the project's tasks) adds that repository to itself, check two things: your GitHub account has push access, and the repository has the Claude GitHub App installed. These match the prerequisites for a project repository, meaning one that every cloud thread clones. Projects are a public beta feature available on Pro, Max, Ultra, Team, and Enterprise plans.